**Q:** After tuning the prompt for our Claude app I retested one effort notch lower, and it passed. Tempting to keep stepping down through cheaper models and efforts. Should I?

**A:** No. In an eval-driven cost-reduction search, the retest after prompt tuning covers a single model and effort combination; it does not reopen the search. The decision rule has two outcomes. If that cheaper combination passes and costs less than the incumbent (the configuration you held going in), it is promoted and becomes what the final confirm run tests. If it fails either condition, the incumbent stands and goes to the confirm. Check that your passing result is under the incumbent's cost, then move on to the confirm.